**Serving distance, temperature and weight questions with a single tool**

"Convert 100 kilometers to miles.", "What is 72°F in Celsius?" and "How many pounds is 5 kilograms?" ask about three different quantities, yet in the Claude Agent SDK one custom tool can answer all of them. The tool declares a category parameter restricted to fixed values, and Claude chooses the category and the units from the wording of each prompt. The category parameter is `unit_type`, and the tool is `convert_units`. In Python, the enum requires a full JSON Schema dict, containing this property:

```python
"unit_type": {
    "type": "string",
    "enum": ["length", "temperature", "weight"],
    "description": "Category of unit",
}
```